**Delete Skill Version with curl (Claude API)**

Delete Skill Version can be called with curl against `https://api.anthropic.com` to delete one version of a skill. The command sets the method with `-X DELETE`, sends `anthropic-version: 2026-10-21`, and passes the API key as a bearer token in the `Authorization` header. `$SKILL_ID` names the skill and `$VERSION` names the version.

```bash
curl https://api.anthropic.com/v1/skills/$SKILL_ID/versions/$VERSION \
    -X DELETE \
    -H 'anthropic-version: 2026-10-21' \
    -H "Authorization: Bearer $ANTHROPIC_API_KEY"
```